**Q: I'm new to this. How would grow-pipeline know how I write, and what do the emails come out like?**

It relies on a shared voice profile, a record of how you write. In Step 3 of `grow-pipeline`, in Anthropic's Small Business plugin, the `outreach-composer` skill works against the prospect list you approved, using each prospect's reason for contact and that profile. If no profile exists yet, one is built from 15 to 30 of your own sent messages before a word of copy is written.

You get a grounded sequence of messages for each prospect. The first message is under 120 words, and every touch carries a fresh reason to exist. The copy is also run against a check the skill calls the slop test before you see it.